A `user.tool_confirmation` event has a `tool_use_id`, set to the `id` of the paused tool event, and a `result` of `"allow"` or `"deny"`. In Claude Managed Agents it is sent through `client.beta.sessions.events.send` in the TypeScript SDK. The `approve()` function below is yours to write: it asks a person or applies your own rule. It should lead to `deny` on unattended runs, and it should never allow every paused call.

```typescript
await client.beta.sessions.events.send(session.id, {
  events: [
    {
      type: "user.tool_confirmation",
      tool_use_id: event.id,
      result: (await approve(event)) ? "allow" : "deny",
    },
  ],
});
```